# Plan Review: Moving Design Systems From Standalone Claude Design to Claude

A Team plan admin drafted four steps for leaving claude.ai/design before it closes on December 14, 2026. The reviewer's comments follow each one.

> **Step 1.** Move with Organization-wide sharing off, then switch it on so everyone gets the design systems.

This order fails. With the setting off during the move, each item arrives shared only with its owner and the people added by name, and enabling the setting later shares nothing. The reverse also holds: a design system moved while the setting was on stays shared after it's turned off, until someone who manages it stops sharing it.

> **Step 2.** After the move, turn off "Published" on the unfinished rebrand so it isn't in everyone's menu.

Do this before the move, in the standalone version. The rebrand then reaches only its owner and named people. Afterward the toggle changes nothing in Claude. Keep the organization's default design system published.

> **Step 3.** Click "Finish setting up" everywhere, and undo it if we dislike the result.

There is no undo. This option, shown to editors, has Claude reorganize the files so sections can be previewed and edited, and custom navigation or interactive pages may not return as they were. Download a copy from the standalone version first.

> **Step 4.** If something looks wrong, I'll delete the artifact and move it again.

Deleting the artifact, the design system's form in Claude, removes its link, version history, comments, and changes or sharing made in Claude. An admin or the Primary Owner can delete it but can't move the design system. It also can't move again if the owner has left, a payment is past due, the plan is Free, the HIPAA-ready configuration applies, or Artifacts, Design systems, or Claude Design is off for the organization or the owner's role.